A product manager is preparing a slide for her team and plans to write that the extraction system correctly captured most of the relationships in the test documents. Before she does, she wants to know what the number she is quoting really proves.

If it is relation recall from the knowledge graph evaluation in Anthropic's claude-cookbooks repository, it proves less than her sentence claims. The evaluation counts a relation as correct when its two endpoints match a hand-labeled (source, target) pair, and it ignores the predicate, the words that describe the link. A wrong label like "destroyed" passes where "commanded" was meant.

For that reason the reported relation recall is an upper bound. It measures whether the extractor found the right *connections*, not whether it labeled them correctly. Her slide can report found connections and should not claim correct labels.